Tear sheets, earnings previews and funding digests built on S&P Capital IQ come from a partner plugin named sp-global in Claude for Financial Services. The anthropics/financial-services repository lists one more partner plugin, aimed at rates, currency and options work. Bond RV, swap curves, FX carry, options vol and macro-rates monitoring, all on LSEG data, are supplied by that plugin, which is called lseg.